**Where the skills and the pagination token appear in a skills listing**

Code that parses a skills listing from the Claude API has two things to read: the skills themselves and a marker for whether more exist. In the response of the beta List Skills endpoint, `GET /v1/skills`, the skills sit in an array named `data`, whose items have the type `BetaSkill`. The marker is `next_page`, which holds a string token while further results are available and becomes `null` once they are exhausted. The array is wrapped in this object and is not the top-level value.